# Upgrade checklist: behavior that changed in Claude Code 2.1.83

Some changes in Claude Code 2.1.83 alter existing habits, agent definitions or files. Check these items when moving to this version.

1. **Relearn one shortcut.** "Stop all background agents" left `Ctrl+F`, where it shadowed readline forward-char, and moved to `Ctrl+X Ctrl+K`. The `chat:killAgents` action, along with `chat:fastMode`, can be rebound in `~/.claude/keybindings.json`.
2. **Separate redrawing from clearing.** `Ctrl+L` clears the screen and forces a full redraw. The prompt input is cleared with `Ctrl+U` or double-Esc. The external editor still opens with `Ctrl+G`, and `Ctrl+X Ctrl+E` was added as an alias.
3. **Replace `TaskOutput`.** This tool was deprecated in favor of calling `Read` on the output file path of the background task.
4. **Review agent frontmatter.** An agent that should start on its own can declare `initialPrompt`, which is auto-submitted as the first turn.
5. **Measure `MEMORY.md`.** The memory index truncates at 25KB in addition to its 200-line limit, so check its size as well as its line count.
6. **Check sessions that use `--channels`.** This flag lets MCP servers push messages into a session. While it is active, `AskUserQuestion` and the plan-mode tools are disabled. The permission relay from version 2.1.81 is a separate feature, through which a channel server that declares the permission capability can forward tool approval prompts to your phone.